Getting two people into the same Zoom Video SDK session comes down to having both pass an identical string when they join. In this example from the Zoom plugin's `build-zoom-video-sdk-app` skill, the first call creates the session and the second enters it.

```javascript
await client.join('my-custom-session-123', signature, 'User Name');
await client.join('my-custom-session-123', signature, 'Another User');
```

The shared string may be anything the developer chooses, and it becomes the session identifier. In the call shape `client.join(topic, signature, userName)` it is the first argument, and the Video SDK calls it the topic.